**Q: New to the Claude API here. My agent resends the same huge system prompt and tool definitions on every turn. Do I really have to pay full price for them each time?**

No, prompt caching exists for this. It lets Claude reuse an already-processed prefix (the unchanging opening part of your request) across calls by storing it temporarily on the server. Without it, a system prompt and tool schemas are reprocessed at full input price on every turn. The claims agent in the Claude Cookbook's cost optimization guide (August 9, 2026) carried about 13K such tokens. With caching, you pay a premium to write the prefix, then a fraction of the input rate to read it back, and that fraction differs by model. One condition applies: the prefix block must not change between calls.